Agent Skills load on demand. A skill is a folder of instructions, scripts, and resources, and Claude accesses one only when it is relevant to the task at hand. While working, Claude scans the available skills for a match. When it finds one, it loads just the minimal information and files needed. Anthropic says this keeps Claude fast while still giving it access to specialized expertise.